`common_area_outbound_calling_rule` is the resource name that Zoom Phone granular OAuth scopes use for outbound calling at the common area level. The Zoom plugin's granular scopes reference in anthropics/knowledge-work-plugins lists one scope per action, each with an `:admin` form and a `:master` form. The `:admin` forms are:

```
phone:read:common_area_outbound_calling_rule:admin
phone:write:common_area_outbound_calling_rule:admin
phone:update:common_area_outbound_calling_rule:admin
phone:delete:common_area_outbound_calling_rule:admin
```

The endpoints they cover handle countries and regions as well as exception rules.